Noor manages a design studio and uses Claude Cowork for dozens of things. She wants to know which of them deserve a dedicated workspace and which can stay as one-off conversations.

The dedicated workspace is a project, and three kinds of work suit it well. A client or account is one: meeting prep, follow-ups and review drafts all happen inside the project, alongside the folder of notes and deliverables. A recurring deliverable is another, such as a monthly report or quarterly review, where each cycle is a new conversation in the same project that builds on the last. The third is a launch or initiative, which keeps briefs, decisions and status updates in one place until it ships. For Noor, that points to projects for her retainer client, her monthly studio report and the website redesign now underway.